**Reading `error.details.error_code` after a failed connector block**

When a request to block a directory connector for a Claude Enterprise organization fails, the field to inspect in the response body is `error.details.error_code`. A 403 may carry `sandbox_egress_restricted` there. A 503 may carry `block_not_recorded`, which signals that repeating the request will finish a block left unrecorded after members were denied. General HTTP errors remain possible as well. These two codes belong to the Claude API's Set Connector Request Block endpoint, part of the Connectors API, which is in beta.